Three samples show how AI can be combined with Zoom Realtime Media Streams (RTMS), the service that delivers live Zoom media to a backend. For Whisper transcription, the sample is `videosdk-rtms-transcribe-audio`. For an AI meeting assistant that produces summaries, it is `rtms-meeting-assistant-starter-kit`. A production meeting assistant with a database is found in `arlo-meeting-assistant`. The descriptions are those of the Zoom plugin's `zoom-rtms` skill in the anthropics/knowledge-work-plugins repository.